"Quick Probes" is step 6 of the Zoom plugin's Meeting SDK Web Client View runbook in Anthropic's knowledge-work-plugins repository. It contains three tests. Initialization and authentication must succeed before a join or start attempt. The join/start flow must complete once on the target platform without stale state. The core media controls, which are audio, video and share, must respond to expected events.